**Q: In the Claude Cookbook Skills notebook, I expected beta headers on the client constructor, but there are none. Is the setup incomplete?**

It's complete. The "Introduction to Claude Skills" notebook (October 14, 2025) creates a plain Python SDK client and adds the beta headers per request, when Skills are used. The configuration loads `.env` from the parent directory and reads two environment variables:

```python
import os
from pathlib import Path
from anthropic import Anthropic
from dotenv import load_dotenv

load_dotenv(Path.cwd().parent / ".env")
API_KEY = os.getenv("ANTHROPIC_API_KEY")
MODEL = os.getenv("ANTHROPIC_MODEL", "claude-sonnet-4-6")
client = Anthropic(api_key=API_KEY)
```

`ANTHROPIC_MODEL` falls back to `claude-sonnet-4-6` when it isn't set. `ANTHROPIC_API_KEY` has no default, and the notebook raises a `ValueError` if the key is missing.